Deletion by the developer is what ends the storage of a session transcript in the Claude Managed Agents beta; until that happens the transcript stays, as each session is a stateful resource. On eligibility, self-hosted Managed Agents under Legacy ZDR is the only setup that is excepted. For every other setup, the feature's status is not eligible for ZDR, or zero data retention.